A news aggregator tags thousands of headlines with Claude in a nightly PHP job. The application traces its Claude API calls with OpenTelemetry, and the tagging job floods the output, burying the reader-facing chat requests that the developer wants to study. He considered removing tracing from the whole app.

A narrower switch exists in the Anthropic PHP SDK. Passing `openTelemetry: false` to the `Anthropic\Client` constructor turns spans, the records of traced operations, off for that one client. The tagging job gets its own quiet client, and the chat code keeps an ordinary one:

```php
use Anthropic\Client;

// Chat feature, after the tracer provider is registered globally.
$client = new Client();

// Nightly tagging job: spans off.
$quietClient = new Client(openTelemetry: false);
```

Because the setting belongs to the client, the tagging code needs to make its calls through `$quietClient`.